**I keep hearing that Doppel has a "self-healing" phishing defense built with Claude. What does Claude actually do in it?**

Self-healing here means a detection system that learns from real-world email threats and improves its own detection as a result. Anthropic's case study on Doppel, a small software company in North America that uses the Claude Agent SDK, describes Claude taking on the most demanding part of that work: diagnosing why a detection failed and proposing a fix. In practice, Claude helps find the pattern behind an attack, then suggests changes so that Doppel can catch similar threats in the future. Doppel built the system because attackers now use AI to launch new campaigns in minutes.